Elena maintains an open-source library and matches commits in her repository against Claude Code's telemetry. Most matches succeed, but some recorded hashes are shorter than expected and her exact-match lookup misses them.

The length depends on where the commit is. With `OTEL_LOG_TOOL_DETAILS=1`, a successful `git commit` through Claude Code's Bash tool adds `git_commit_id` and `git_branch` to the `tool_parameters` JSON string on the OpenTelemetry `claude_code.tool_result` event. When the commit is the HEAD of the session's working directory, `git_commit_id` holds the full SHA. In any other case it holds git's abbreviated SHA. Elena's lookup therefore has to accept both forms.

She also needs to allow for a missing branch: `git_branch` names the branch that received the commit and is left out when the commit was made on a detached HEAD.